Before a weekend of maintenance on the collector, Hana paused the flow of traces with one line of Terraform. On Monday she removed the line, expecting the flow to resume, and no traces arrived.

That line was `traces.enabled`, a Boolean setting of the `anthropic_telemetry_destination` resource in the Anthropic Terraform provider. It controls whether the destination, an OpenTelemetry endpoint belonging to the organization, receives traces. It defaults to true on create and cannot be null.

The default did not return because, in Terraform, removing `enabled` from the configuration leaves the destination at its current value, which for Hana was false. Turning traces back on needs `enabled = true` set explicitly:

```terraform
resource "anthropic_telemetry_destination" "example_telemetry_destination" {
  endpoint_url = "https://gateway.example.com"
  workspaces   = { all = {} }
  traces       = { enabled = true }
}
```